# Briefing: three scope labels in an `fto-triage` memo

**For:** anyone reading output from the `fto-triage` skill in the ip-legal plugin of Anthropic's claude-for-legal repository. The skill takes a first look at patents that could block a product and does not deliver a freedom-to-operate opinion. Three labels that it instructs Claude to use show how far a memo reaches.

**The no-search statement.** A memo produced without a connected patent database contains a fixed paragraph opening "No patent database search was run." It confirms that the triage touched no corpus, naming Solve Intelligence Patents, USPTO Patents Full-Text, EPO Espacenet, Google Patents and PatSnap. It limits the analysis to patents and applications that the user named or that arose in conversation, and it requires a structured search across the jurisdictions in scope before anyone relies on the triage for a launch decision. The claim-chart first pass still follows.

**Items marked as signals.** Where the user allows and the information is available, the memo may list competitor filings around the product area, known targeting of the technology class by non-practicing entities (NPEs), such as network-coding NPEs in the Eastern or Western District of Texas or Delaware, standards-essential declarations at IEEE, ETSI or 3GPP when a relevant standard is involved, and litigation reported in CourtListener/RECAP, Unified Patents or Lex Machina. These are reasons to look harder. They are not identified patents and do not substitute for a search.

**The US-framework notice.** If non-US jurisdictions are in scope, the memo says that it applies the US claim-charting framework. Its example is a product manufactured in China and sold in the EU, which needs CNIPA and EP analysis instead of a US claim chart. Claude can flag what a US analysis surfaces, but infringement and validity calls need jurisdiction-specific review.